A flight comparison assistant keeps several airline sites open side by side. Its developer, wiring her browser to `claude-fable-5-2`, wonders what sentence to send back when the agent opens, switches, lists or closes a tab.

No sentence is needed. In a driver for the beta browser toolset of Anthropic's Python and TypeScript SDKs (a subclass of `BetaAbstractBrowserToolset20260801`), the four tab members have fixed return values:

- `new_tab` returns a tab entry.
- `switch_tab` returns a tab entry.
- `list_tabs` returns a list of tab entries.
- `close_tab` returns nothing.

For all four, Claude reads the `browser_state` block alone, with no confirmation text. The SDK builds that block from the driver's state report, which `_browser_state` (`browserState` in TypeScript) returns and which lists every open tab. Her effort belongs in keeping that report accurate after each tab operation.